**To keep things small I store only an ID and a score per case. Is that enough for the `/claude-api build-eval` report?**

No, a `results.jsonl` row for a Claude eval carries more than that. Each JSON object has `prompt_id`, `prompt` (the complete text), an ordered `tags` list, `stop_reason`, `status`, `grade` and `model`. It also has whichever side-channel metrics you chose to track, meaning per-case measurements beside the grade, such as `latency_s`. In Python, a row might be built like this:

```python
row = {
    "prompt_id": prompt_id,
    "prompt": prompt,
    "tags": ["billing", "hard"],
    "stop_reason": stop_reason,
    "status": "ok",
    "grade": True,
    "model": response_model,
    "latency_s": latency_s,
}
```

Take `model` from the API response rather than from your config. `status` is either `ok` or `truncated`.